Dmitri runs product for a scheduling tool and writes progress notes for different readers on different rhythms: something for executives each month, something for the support team each week. He keeps an old note for each group and edits it by hand.

In Claude Cowork, the `/stakeholder-update` skill is built for this job. It is part of the Product Management plugin, and it generates a stakeholder update tailored to audience and cadence, meaning who will read it and how often it goes out. Dmitri adds the plugin in Cowork and runs `/stakeholder-update`. The same plugin includes `/metrics-review`, which reviews and analyzes product metrics, so the two skills serve different needs: one analyzes the numbers and the other writes to stakeholders. If an admin manages plugins at his company, Product Management may not be available to him yet.